Before a demo, Lucía connected her room booking tools to Claude Code, saw a reassuring reply in the terminal, and moved on. Halfway through the session Claude had no booking tools, because she had mistyped a folder name.

She had added an MCP server, a program that gives Claude tools, with `claude mcp add`. That command replies with two lines. The first begins with `Added`:

```plaintext
Added stdio MCP server rooms with command: uvx --from mcp[cli]==2.4.0 mcp run /path/to/server.py to user config
```

The second begins with `File modified:` and gives the full path of the file written, which at user scope is `~/.claude.json` in the home folder. `Added` confirms only that Claude Code saved the start command; the command hasn't been run. A wrong path therefore stays hidden until the session. Running `claude mcp list` right after adding would have shown Lucía whether the server starts.